A newly hired marketing coordinator hears colleagues mention the system that holds all the company's translated website copy, and she wants to know what it is before her first localization meeting. She finds its entry in the Claude plugin marketplace under the name Smartling.

The marketplace listing describes Smartling as a cloud-based translation management platform, meaning an online service for getting content translated and keeping the localized versions organized. According to that listing, global brands use it to translate and manage localized content at scale. That description is the listing's own claim about who uses the platform. The same listing offers Smartling as a plugin: an MCP server that brings the platform's translation and localization tools into an AI assistant, with an "Add to Claude" button on the page.